**A three-line poem used over a hundred output tokens**

Hana builds a greeting-card app that asks Claude for haiku. The poems are tiny, but the output token counts in her monitoring are far larger than the text she prints.

The Claude Python SDK's OpenTelemetry tracing (beta; attributes can change between versions) explains the gap once content mode records the messages:

```python
content_client = anthropic.Anthropic(open_telemetry={"traces": {"content_mode": "content"}})
```

If the model thought before answering, the request span's `gen_ai.output.messages` has a `reasoning` part ahead of the `text` part. That part is the thinking block in span form, and its tokens are included in `gen_ai.usage.output_tokens`. In one traced `messages.stream()` call, `claude-sonnet-5-5` counted syllables in a `reasoning` part and then wrote a 17-syllable haiku, for 167 output tokens in total.

Content mode exports prompts and responses to Hana's backend, under its retention policy, so production stays on `metadata_only` unless her data-handling policy covers that export.